Availability alone does not settle where test inputs for a Claude-powered application come from; the owner also has to be comfortable using the source. The first option meeting both conditions wins, checked in this order: real production transcripts or logs, then bug reports and support tickets describing failures, then examples the developer writes by hand, and finally cases generated from the codebase. An app with no logs but an active bug tracker would start with the tracker. This ranking belongs to the `/claude-api build-eval` workflow.